Dele, an IT technician at a college, has installed a lecture-capture bot on a new Windows machine, and it reports a network error. He wants to learn from a command prompt whether the machine can reach Zoom at all.

The Zoom plugin's troubleshooting guide for the Zoom Meeting SDK on Windows tests connectivity in two steps. The `ping` commands check DNS resolution, and the `curl` commands check HTTPS connectivity:

```bash
# Test DNS resolution
ping zoom.us
ping us01web.zoom.us

# Test HTTPS connectivity
curl https://zoom.us
curl https://us01web.zoom.us
```

If a proxy is required, its settings go in `InitParam`, alongside the web domain. The guide leaves the proxy value as a commented placeholder:

```cpp
InitParam initParam;
initParam.strWebDomain = L"https://zoom.us";
// Add proxy settings if needed
// initParam.proxy = ...;
```

Dele runs the four commands and passes the results to the bot's developer.